Start, Build, and Scale, three usage tiers on Claude Platform on AWS, each carry a monthly spend cap. Once an organization's usage for the calendar month reaches its tier's cap, API requests fail with HTTP 429. Retries keep failing until 00:00 UTC on the first day of the next month or until the organization moves to a higher tier. Requesting a higher tier is how you raise the cap or regain access sooner.